A newsroom's backgrounder agent gets requests such as "brief me on the mayoral candidates' housing, transit and tax positions." Its developer has added `{"type": "self"}` to the roster in Claude Managed Agents (beta), so the agent can hand work to copies of itself, and now he wants to shape how it divides a request. The coordinator, meaning the agent that delegates, receives delegation tools automatically and decides when to use them. Its `system` prompt is where he describes the approach:

```python
system="You are a research assistant. When a request splits into independent sub-questions, delegate each to a copy of yourself, one self-contained task per copy, then verify and combine their reports."
```

This Python SDK argument to `client.beta.agents.create(...)` names the trigger (independent sub-questions), the size of each handoff (one self-contained task), and what the coordinator does with the reports. With workflows enabled, he also adds a sentence saying when to start a workflow run.